# Design note: an admin script for Managed Agents in PHP

This note sketches a small command-line tool for a team that runs Claude Managed Agents with the PHP SDK. Agents are persistent objects, created once and referenced by ID, so the script starts from a stored agent ID. It offers three commands.

**History.** Because an agent is versioned, the first command prints all of its versions with the time each was updated. It calls `$client->beta->agents->versions->list()` and iterates with `pagingEachItem()`. The `updatedAt` field is a date, so it is formatted before printing.

```php
foreach ($client->beta->agents->versions->list($agentId)->pagingEachItem() as $item) {
    echo $item->version . ' ' . $item->updatedAt->format(DateTimeInterface::ATOM) . "\n";
}
```

**Archive.** The second command passes the ID to `archive()` and prints the `archivedAt` date from the response.

```php
$result = $client->beta->agents->archive($agentId);
echo $result->archivedAt->format(DateTimeInterface::ATOM) . "\n";
```

**Trace link.** The third command turns a session ID into the address of that session's trace. A session is a run started against an existing agent. The workspace segment of the URL is a setting in the script: it is `default` when the API key is in the Default workspace, and the workspace ID in every other case.

```php
$workspace = 'default'; // use the workspace ID if the key is not in the Default workspace
echo "https://platform.claude.com/workspaces/{$workspace}/agents/sessions/{$sessionId}\n";
```

All agent calls in the script go through the SDK's `beta` namespace, as `$client->beta->agents`, with `$client` built by `new Anthropic\Client()`.